A website-monitoring product uses one lead agent that hands narrow chores to helper agents: fix this broken link, repair that malformed tag. Thousands of chores run each night, each clearly spelled out, and the developer wants helpers that are quick without being careless.

Claude Fable 5.2 at `low` effort fits. Effort controls how much the model thinks and how long turns take, and `low` suits quick back-and-forth, well-specified tasks, and high-volume workloads such as intelligent, fast subagents (helpers that a lead agent starts).

On coding evaluations, Claude Fable 5.2 performs better than past models do at `low`. In Anthropic's testing it scored close to what Claude Fable 5.1 did at higher effort. One caution applies: Claude Fable 5.2 is more likely to stop early at lower levels, so the helpers' system prompt should tell them to finish the whole task.